**The access check prompt in Claude Tag**

One message shows what Claude Tag is connected to in a given Slack channel:

```text
@Claude what can you access from this channel?
```

The reply covers the channel's connections, such as the GitHub connection needed for repository work, and also lists which repositories the channel can reach. If a connection turns out to be missing, an admin can add it.